**Q: Which setting decides a federated token's permissions?**

*There's `oauth_scope` on the federation rule and `organization_role` on the service account. If they disagree, does the broader one win?*

Neither overrides the other. A token gets only what both allow. An Anthropic service account is just an identity, and its abilities come from its workspace memberships and the federation rules that target it. `organization_role` is an optional argument on `anthropic_service_account` in the Terraform provider and defaults to `developer`. Take a GitHub Actions workflow whose rule has `oauth_scope = "workspace:developer"`. It can manage resources inside the workspace on the Claude API, but not organization resources such as workspaces, service accounts, federation issuers and federation rules. Those need the `org:admin` scope together with the `admin` role.